A response to a Safety Case is final. In Anthropic's Safety Cases API (beta), the response is how an organization reports what it found after investigating the case's flagged messages, and sending it closes the Safety Case. Because the case is then closed, the organization can't change its response later.